**Can Claude help examine a screen recording or clip?**

It can, once the clip is split into individual frames. Take a recording of a product demo: breaking it into still images gives the model something it can analyze as pictures. The models Anthropic names for this approach are Claude Opus 4.5 and Claude Opus 4.6, which can be used to analyze videos by way of their frames and whose vision is stronger than that of earlier Claude models.